Staff at a car-wash franchise's second data site lost access to Claude's answers about supply orders, while the first site kept working. The developer is puzzled, because no expiry banner ever appeared in the admin settings.

The page for an MCP tunnel in Claude Enterprise does warn, 30 days before the last valid connect token or certificate authority (CA) expires. The word "last" explains this case, and the warning has three gaps in total:

- It stays silent while another install's token or CA lasts longer. The first site's newer token kept the page quiet while the second site's token ran out.
- It never covers the server certificate.
- It comes too late for the **Your own CA** option, whose CA must be replaced more than 90 days early.

The franchise's developer sets a separate reminder for each tunnel credential.